Replacing the core dependency is the wrong move when adding client-side MCP helpers to a Java project that calls the Claude API. `AnthropicOkHttpClient` is supplied by `anthropic-java`, so that line remains and a new one joins it. In Gradle the result is:

```kotlin
implementation("com.anthropic:anthropic-java:3.27.0")
implementation("com.anthropic:anthropic-java-mcp:3.27.0")
```

Note the matching `3.27.0` on both lines: the Anthropic Java SDK's add-ons use the same version as the core artifact. Before adopting the helpers, confirm the Java version that `anthropic-java-mcp` requires.